Henrik owns his company's Claude Enterprise organization. Staff work side by side in an open-plan office, and spoken back-and-forth chats with Claude have become distracting, so he wants them switched off for everyone instead of asking each person individually.

The feature in question is voice mode, which lets people speak to Claude and hear its responses. It is in beta and available on all plans, Enterprise included, through Claude Mobile, Claude Desktop and the web. An Enterprise owner who wants it disabled for the organization does so by reaching out to Support. Henrik can find how to make contact at https://support.claude.com/en/articles/9015913-how-to-get-support and ask for voice mode to be disabled. He should name voice mode specifically, since dictation, which only converts speech into typed prompts, is a different feature.